**Q: If my MCP server connects users to third-party services, is it an OAuth client or an OAuth resource server?**

It is both. In external authorization, which a Model Context Protocol (MCP) server initiates through URL mode elicitation (directing the user to an external URL), the server plays two roles under the 2026-07-28 specification. Toward the MCP client, it is an OAuth resource server. Toward the third-party resource server, it is an OAuth client.

A typical scenario shows why. An MCP client connects to an MCP server that integrates with various third-party services. When the client calls a tool that requires one of those services, the MCP server needs credentials for that service, and it obtains them in its OAuth client role. Those credentials MUST NOT transit through the MCP client.